A pull request for a cheese shop's pairing-suggestion service adds a "can we reach Claude?" gate to the deploy script. The gate runs the command-line tool's sign-in report and continues if the command exits cleanly. The reviewer isn't sure that proves anything.

The doubt is justified. In Anthropic's `ant` CLI, `ant auth status` reports status only, so scripts shouldn't use its exit code as a health check. Its value lies in the output a developer reads:

```sh
ant auth status
```

It shows which credential source and which profile (a saved login) won, which matters because `ant` takes the first match in a fixed order. It also shows an `expires` time and the `Config dir`. That folder is the value to give `ANTHROPIC_CONFIG_DIR` when an SDK can't find the login. The gate should come out of the script, and the command stays useful for diagnosis in a terminal.